**How to request user input from an MCP server during `tools/call`**

These steps follow Model Context Protocol proposal SEP-2322, Multi Round-Trip Requests (created 2026-02-03). Its status is Final, so consult the current MCP specification for changes made since. The mechanism is the `InputRequiredResult`, a reply that tells the client the request is incomplete.

1. **Confirm the request type.** `CallToolRequest` qualifies, as do `GetPromptRequest`, `ReadResourceRequest` and `GetTaskPayloadRequest`. This restriction builds on SEP-2260, and servers MUST NOT use the reply anywhere else. The exclusions at the time of writing were the listing requests (`ListToolsRequest`, `ListPromptsRequest`, `ListResourcesRequest`, `ListResourceTemplatesRequest`, `ListTasksRequest`), the other task requests (`GetTaskRequest`, `CancelTaskRequest`, `TaskInputResponseRequest`), the subscription pair (`SubscribeRequest`, `UnsubscribeRequest`), and `InitializeRequest`, `PingRequest`, `CompleteRequest` and `SetLevelRequest`.

2. **Pick a key for each question.** The server assigns the keys of `inputRequests`. Here a form elicitation goes under `github_login`.

3. **Add state if the retry needs it.** Put it in the `requestState` string. The client is required to treat that string as opaque and sends it back on the retry, so a server for an ephemeral tool does not have to store anything.

4. **Reply under the original call's `id`.** For a call sent with `"id": 2`:

```json
{
  "jsonrpc": "2.0",
  "id": 2,
  "result": {
    "resultType": "input_required",
    "inputRequests": {
      "github_login": {
        "method": "elicitation/create",
        "params": {
          "mode": "form",
          "message": "Please provide your GitHub username",
          "requestedSchema": {
            "type": "object",
            "properties": { "name": { "type": "string" } },
            "required": ["name"]
          }
        }
      }
    },
    "requestState": "foo"
  }
}
```

5. **Read the retry.** The user's answer arrives in a new `tools/call`, under `inputResponses.github_login`, alongside `"requestState": "foo"`.